`invalid_request_error` is the error type that the Claude API returns when the `anthropic-beta` header carries an invalid beta name. That header is how a request opts in to experimental features, and a bad value in it leads to an HTTP `400` error response. A request containing the header below would fail with that status and type:

```http
anthropic-beta: invalid-beta-name
```